**What stays untouched when a Claude agent loop takes on a beta feature**

Tracking running calls, holding a `wait` call until work finishes and sending late results all remain as written. A Python or TypeScript program built on the Messages API's async tools needs two kinds of edit to use a beta feature: a different `create` call with the feature's header, and renamed types. The reason is that both SDKs define `status` and the wait tool in their beta types too, for example under `anthropic.types.beta` in Python and `Anthropic.Beta` in TypeScript.